`Idempotency-Key` is not accepted by any endpoint of the Claude Plugins API. Repeating a Create a plugin or Create a version upload can therefore store the same files twice, and a single version cannot be deleted afterward. Work out whether a failed upload was stored before sending it again. Those checks are read requests, so the API key needs a read scope in addition to `write:plugins`.